# Decision guide: should Claude Code use the LLM gateway you already run?

An LLM gateway forwards model requests from clients to a provider. If your organization operates one, you can point Claude Code at it as an alternative to Claude apps gateway. These questions help settle whether that fits.

**Does the gateway speak a format that Claude Code supports?** That is the compatibility requirement. Any gateway exposing a supported API format works.

**Is the plan to serve non-Claude models to Claude Code?** Anthropic doesn't support routing Claude Code to non-Claude models through any gateway, so that plan falls outside what is supported.

**Are you counting on Anthropic to vouch for the product?** Anthropic doesn't endorse, maintain, or audit third-party gateway products.

**Do you want central control?** A gateway puts credentials, usage tracking, cost controls, audit logging, and provider switching in one place. If those are the needs, a gateway addresses them.

**Might you change providers later?** Check which format the gateway exposes. A single Anthropic-format endpoint, whatever the upstream, lets you swap the provider in gateway configuration while developer machines stay as they are. A provider's own format binds the client configuration to that provider, and it alters what Claude Code sends and which defaults apply.

**Can a team own it over time?** The gateway becomes infrastructure that your organization operates. Each Claude Code release adds capabilities, and a gateway that fails to forward them breaks the matching features. Someone has to keep the gateway product updated as Claude Code evolves.